The code execution tool on Claude Platform is not eligible for zero data retention (ZDR). The tool runs Claude's Bash commands and file operations inside a sandboxed container, and the data in that container is retained for up to 30 days. The feature's status is stable, and its ZDR eligibility is marked as not eligible.